# Case study: keeping a language-tutoring session on track with Claude Sonnet 5.6

An example tutoring app moved from Claude Sonnet 4.5 to Claude Sonnet 5.6. Its sessions run for many turns on the Messages API.

The old code ended each request with a partial assistant message, a prefill, that restated the learner's level. Claude Sonnet 5.6 answered with a 400 error: `This model does not support assistant message prefill. The conversation must end with a user message.` Apps coming from Claude Sonnet 4 or Claude Haiku 4.5 meet the same error.

The team sorted its prefills by job. The level reminder went into the user turn. So did plain instructions against needless refusals, which are usually enough, and the resume text "Your previous response was interrupted and ended with `[previous_response]`. Continue from where you left off." A prefill that skipped greetings became a system prompt request for direct answers. The JSON quiz format moved to structured outputs, with revised schema keywords and response handling, and error classification moved to a tool with enum fields.

Later, a lesson text in an early message had to be corrected during live sessions. Claude Sonnet 5.6 checks that everything before a returned thinking block is unchanged, and by default it rejects an edited history. For those sessions, the app sent the `thinking-binding-controls-2026-08-01` beta header with this body:

```json
{
  "model": "claude-sonnet-5-6",
  "max_tokens": 16000,
  "thinking": {
    "type": "adaptive",
    "block_binding": { "prefix_mismatch_behavior": "drop_block" }
  },
  "messages": [{ "role": "user", "content": "..." }]
}
```

The setting stayed on until each edited conversation ended. The API removed the thinking blocks that failed the check and listed them in `input_transformations`, a top-level array in the response, which the app logged. The team treated this as a stopgap because dropped blocks can push output tokens higher.